A concert ticketing company's agent can look up bookings and issue refunds. The developer worries that a customer typing "refund me now" could be enough to send money that cannot be taken back, yet he does not want to treat every lookup the same way.

Claude Managed Agents (beta) sets approval per tool through `permission_policy`, written `permissionPolicy` in Java and PHP and `PermissionPolicy` in C# and Go. The recommended value on most tools is `auto`. A tool should use `always_ask` instead in two cases: when its changes outside the sandbox cannot be undone, or when relayed end-user text alone should not make it run.

The refund tool meets both conditions, so `always_ask` is the policy that fits it.